**Sealed Safety Data storage** and **Safety Case and Transcript storage** are the two workspace selections for buckets on the Claude Console's Data retention page, used in Enterprise Frontier Safeguards (EFS, in beta). The first sets the Safety data bucket, for encrypted data. The second sets the Case bucket, for readable Transcripts and Safety Cases. Either can use a bucket connected under **Storage destinations**. Plan on the same bucket for both: a different one might not receive Transcripts and Safety Cases, even if the save succeeds.